The single-cell-rna-qc skill for quality control of single-cell RNA-seq data can be added in Claude.ai by an individual Claude user. Download the skill's ZIP file, open skills in Claude, and select Add. Choose the upload option, then select the skill zip file. If skills or Add is missing, search Settings for "Code execution" and make sure it is on; on a Team or Enterprise plan, contact your team admin.